**Stepping away from a Claude Code cloud session**

Leave a Claude Code cloud session untouched for a few minutes in an Anthropic-hosted environment and its VM pauses. The files are saved at that point, though the paused machine may be reclaimed later on. Restarting is blocked in one case: the VM belongs to a personal environment, and the organization has turned personal environments off. This pause-and-reclaim behavior is the time limit for idle sessions.